**We run EFS on Claude Platform without a Transcript bucket and are adding Claude Models on Google Cloud (Anthropic managed). Can we copy that setup?**

Not as it is. The **Safety Case and Transcript storage** setting in Enterprise Frontier Safeguards (EFS, beta) controls where Anthropic sends Transcripts, which are readable copies of prompts and responses, and Safety Cases. Whether you need it depends on the platform:

- Claude Platform: optional
- Claude Platform on AWS: required
- Claude Models on Google Cloud (Anthropic managed): required

Your Google Cloud workspace therefore needs a bucket under that setting. On any of the three platforms, the value **Not copied to your storage** means that Anthropic doesn't copy Transcripts and Safety Cases to your storage.